### Error format for `claude --cloud <session-id>`

Running `claude` with `--cloud <session-id>` targets an existing Claude Code cloud session by its ID. Errors from this form of the command follow a consistent layout whether or not `-p` is included: the Claude Code CLI puts `Error: ` at the start. When delivery of a message fails, the CLI wraps the failure like this:

```text
failed to send message to cloud session <id>: <reason>
```